Two details in a document for a prospective client have to come from the advisor directly: the name of the person who will be the point of contact, and the timeframe. Claude is told to request both, and the words "ask the advisor, don't invent" appear once beside the name and again beside the timeline. That rule is written into the "Who You'll Hear From, and When" heading of the "What to Expect" template, which is part of the prospect-intake skill in Anthropic's Claude for Financial Advisors plugin for Claude Cowork.